**Q: Experienced DuckDB user here. My understanding is that the detectors in Anthropic's healthcare fraud-detection skill open the public reference data read-only, in a separate database from the payer's claims. True?**

True. The detectors attach two DuckDB files side by side, the public reference tables and the payer's claims corpus:

```sql
ATTACH '<dataRoot>/data-cache/reference/<q>/reference.duckdb' AS ref (READ_ONLY);
ATTACH '<dataRoot>/data-cache/corpus.duckdb'                  AS corpus;
```

The reference database gets the alias `ref` and the `(READ_ONLY)` option. The claims database gets the alias `corpus`, and its statement carries no such option. These statements appear in the hand-off step of the skill's LOAD-CLAIMS.md guide in the anthropics/healthcare repository, where `corpus.duckdb` is the file produced by loading a payer's claims.